**I was browsing the Claude marketplace and saw the Poptin email plugin. I figured it's only a connector to Poptin's server with nothing else bundled in. Is that right?**

Not quite. The Email Campaigns & Newsletters - Poptin plugin does include a connector, named Poptin Email Campaigns, which connects to `mcp.popt.in`. It also ships with two skills. One is `analyze-poptin-email-campaigns`, which reviews campaign performance and inspects saved segments. The other is `manage-poptin-email-campaigns`, which covers creating, editing, testing, sending, scheduling, pausing, resuming and deleting campaigns. The package therefore has three listed parts: one connector and two skills.